**The LLM-based re-ranking flow**

LLM-based re-ranking with Claude, in the Claude Academy course "Claude with Amazon Bedrock", follows five steps:

1. Run the hybrid search (vector plus BM25) as usual.
2. Merge the results.
3. Pass the merged results to a re-ranker function.
4. The re-ranker sends everything to Claude with a specific prompt.
5. Claude returns a reordered list of the most relevant documents.

The first two steps are the existing hybrid retrieval, and the last three are what re-ranking adds.